**Same minimal request, thinking on one model and not on another**

Send a body with only `model`, `max_tokens` and `messages` to Claude Opus 4.7 or Claude Opus 4.8 through the Messages API, and the answer arrives with no thinking. Point the identical body at Claude Sonnet 5.6, Claude Opus 5.6, Claude Opus 5.5 or Claude Opus 5, and adaptive thinking runs. On those four models, writing `"thinking": {"type": "adaptive"}` changes nothing, because it is equivalent to omitting `thinking`.